A cloud administrator is asked to let a colleague deploy an agent demo into the team's AWS account. First she wants an inventory of its resources.

The archived riv2025-long-horizon-coding-agent-demo repository defines them in the CDK stack `claude-code-reinvent`, in `infrastructure/lib/claude-code-stack.ts`. An ECR repository holds the agent's Docker images, and an EFS file system gives the agent a workspace that survives container restarts. Secrets Manager stores the GitHub token and other secrets. The CloudWatch log group is `/aws/bedrock-agentcore/runtimes/<YOUR_RUNTIME_ID>-DEFAULT`.

There are two S3 buckets, one for screenshots/CDN and one for deploy-preview, and two CloudFront distributions, serving the screenshots CDN and the generated app preview. The IAM roles are `claude-code-agentcore-role` for the container and a GitHub Actions OIDC role. The README advises reviewing the IAM policies before deploying to an account holding real workloads or data.